**Keeping preserved-thinking fixes revertible and attributable**

To undo a single repair without disturbing the others, and to know which repair produced a measured change, the repairs have to be separate. Consider a Claude API application on Claude Haiku 5.5 that both re-renders its system prompt and trims old tool results later. Both behaviors invalidate earlier reasoning under preserved thinking, where `thinking` blocks must match the history before them. They are fixed in two code changes, each measured and then kept or reverted. The migration workflow calls this practice one cause per diff.